**Unicode restrictions on memory paths in the Claude API**

*We build memory paths from titles our users type, accents and all. Is there anything Unicode-specific to handle before we create the memory?*

Yes, two things. For the Claude API's beta memory stores, a `path` must be in Unicode Normalization Form C (NFC), the composed form of Unicode text. It also can't contain control characters, format characters, or the line and paragraph separators U+2028 and U+2029. Normalize the text and remove those characters before calling `POST /v1/memory_stores/{memory_store_id}/memories`. In Python, the normalization step looks like this:

```python
import unicodedata
path = unicodedata.normalize("NFC", path)
```

That line covers only NFC, so filter the forbidden characters separately. The path must still start with `/` and fit within 1,024 bytes.